**Kept tool calls in the thread helper's params**

The SDK thread helper for Claude message threads (beta) keeps the part of a response that arrived before a stream dropped. When that part ends in tool calls, the normal move is to answer them in the next message. Requests with a strict tool or a JSON output format are the exception: don't run those calls. Create a new thread that leaves the response out and ends with your last message. If the helper's params end with the kept `assistant` message, delete it from `messages` first.